An operations coordinator, Leila, tracks event vendors in Airtable and keeps copying rows into Claude Code by hand. She has an Airtable API key and has found a package called `airtable-mcp-server` that starts with `npx`.

That package is a Model Context Protocol (MCP) server, which gives Claude Code access to an outside tool. Since it starts from a launch command, it runs as a local process on her machine, known as a stdio server. The general form for adding one is:

```bash
claude mcp add [options] <name> -- <command> [args...]
```

For Airtable, Leila fills it in like this:

```bash
claude mcp add --env AIRTABLE_API_KEY=YOUR_KEY --transport stdio airtable \
  -- npx -y airtable-mcp-server
```

Here `--env` supplies her key as an environment variable, `airtable` is the server name, and everything after `--` is the command that launches the server.